Every Friday, a reporting tool drafts an engineering digest from GitHub, Slack, Sentry, Grafana and Splunk. Its developer notices that much of the context window is already spent before `claude-opus-5-6` has gathered a single fact for the digest.

The tool definitions are the cause. A typical multiserver setup of those five services can consume about 55k tokens in definitions before Claude does any work. Claude Platform's tool search tool addresses this context bloat: it typically cuts the figure by over 85 percent, because only the 3–5 tools that Claude needs for a given request are loaded.

To apply it, the developer adds `{"type": "tool_search_tool_regex_20251119", "name": "tool_search_tool_regex"}` to `tools` and sets `defer_loading: true` on the service tools that can wait. The full definitions are still sent on every request, and the setting only controls what enters the context window. Claude 4.5 and later models support it.